# Worked example: planning a weekend trip with Claude

A user opens Claude on the desktop app, with web search enabled, and writes, "Help me plan a trip to Denver."

**Step 1: Claude asks for details.** Claude sometimes needs more information before it responds, and it may gather that information through interactive inputs. These are options at the bottom of the chat that the user clicks or taps. In this conversation Claude presents three of them:

- a multiple choice question for the budget range
- a multi-select list of activities
- a ranking interface for priorities such as cost, comfort and location

Whether such inputs appear can vary with the type of question and the information available, so another trip request might not produce them.

**Step 2: The user mixes clicking and typing.** She clicks a budget range but prefers to describe her activities in her own words. The options are never mandatory, so she types her answer in the chat as usual.

**Step 3: A weather check.** She asks, "What's it like in Denver this weekend?" Casual phrasing like this works just as a direct question such as "What's the weather in Tokyo?" does. Claude shows a visual weather display, which covers current conditions and forecasts and is powered by Google Maps. Denver is a US location, so temperatures appear in Fahrenheit automatically. For Tokyo, or anywhere else outside the US, they would appear in Celsius.

**On a phone.** Had she asked from Claude for iOS or Android, the forecast would have arrived as text, since the visual weather display is limited to web and desktop.